**What deadline should my worker queue assume for programmatic calls?**

*I read that the Claude Messages API measures no timeout for async tools, so I set no deadline on any tool job. We also use programmatic tool calling. Am I fine?*

Only partly. The no-timeout point applies to async calls, where you send a running result (`status: "running"`) and your application does the waiting. Calls that Claude's code makes through programmatic tool calling are a different case: they can't be async, and the code waits about 4 minutes for your final result.

Treat roughly 4 minutes as the limit for any `tool_use` block whose `caller` field names code execution. When a job needs more time than that, send a final result inside the window that says the work continues.